**The dispatcher and `Terminating` sandbox pods**

The dispatcher is the component of self-hosted Claude Managed Agents that starts sandboxes on Kubernetes. Minutes after a session ends, it deletes the session's sandbox, so the lookup used for a manual sandbox stop finds nothing. The pod can still be active: while it shows `Terminating`, its code can keep running for up to 6 minutes on a `Ready` node. Another delete doesn't always end it sooner, and `--force` only hides it.